The client ID identifies an app in Sign in with Claude, the beta Claude Platform feature for signing users in with their Claude account. A developer gets it by setting up a sign-in app, which has to happen before the sign-in code is written. After the OAuth app is registered, the ID is copied from platform.claude.com. In Python it can be held as a constant, shown here with an example value:

```python
# Copy from platform.claude.com after you register your OAuth app.
CLIENT_ID = "clid_01ABcDeFgHiJkLmNoPqRsTuV"
```